Overnight, the IT group at a public aquarium renamed every model on its proxy, and the exhibit-label agents still ask for the model IDs they always used. Editing each agent is not needed. A self-hosted Claude Managed Agents server with `inference.provider: gateway` keeps that translation in one place, `inference.gateway.model_map`.

Each key in the map is a model ID that agents can name, and each value is the ID that the model gateway expects. The map is required under the `gateway` provider and has no default. It is a file-only setting with no environment variable, so edit the YAML settings file: `compose.config.yaml` on Docker Compose, or `server.config` in the Helm values on Kubernetes.

```yaml
inference:
  gateway:
    model_map:
      "<first-model-id>": "aquarium-large"
      "<second-model-id>": "aquarium-small"
```

Put quotes around every value, the same rule that `inference.headers` follows, and restart the servers afterward.